The lead developer of a small game studio is wiring up automated vulnerability scans through the studio's AWS account. He wonders whether the pipeline can unlock the models by itself on its first run, or whether he has to ask the colleague who administers the account.

He has to ask. Before the Claude Security plugin's GitHub Action can use Amazon Bedrock, an AWS admin must submit Anthropic's use case form and accept each model's offer with this command:

```bash
aws bedrock create-foundation-model-agreement
```

The IAM role that the scan job assumes cannot do these steps, which is why they fall to an admin. The account must serve three models: Claude Fable 5.2, Claude Sonnet 5 and Claude Opus 4.8. Fable has one extra step that comes first: the admin sets the data retention mode that AWS's model card names.